Personal keys and service account keys in the Claude Console each have a condition that ends their use. A personal key, which acts as a user, stops working when that user leaves the organization. A service account key, which acts as a service account, stops working when that service account is archived.